The advisor tool needs attention when Messages API code moves to Claude Opus 5.6. Coming from Claude Opus 4.8, 4.7, 4.6, or Claude Sonnet 5, use a supported advisor and expect the advice to be encrypted. Coming from Claude Sonnet 5.5 or Claude Sonnet 5.6, replace any Sonnet model that you name as an advisor. Do the same for any Sonnet model named as a fallback.